**For our eval harness I plan to run Claude Code with `--restricted`. That makes it impossible for anything to execute commands, correct?**

No. Restricted mode, designed for evaluation harnesses, removes WebFetch along with the built-in tools that run commands or code. It doesn't block every route: hooks, plugins, and MCP servers that you pass with flags can still run commands, so check what your harness passes in.

```bash
claude --restricted -p "query"
```

If the eval needs one of the removed tools, keep it by naming that tool individually in `--tools`. The `--restricted` flag requires Claude Code v2.1.248 or later.